**Q: Claude Code is in the middle of a long task and I have a quick question about the code. Do I have to stop it to ask?**

No. Use `/btw`, a built-in Claude Code command for side questions. It lets you ask something while Claude is actively working, without interrupting it:

```
> /btw what does the retry logic do?
```

A `/btw` question has the full context of the conversation, so Claude can draw on what the session has covered so far. Two limits apply. It is single-turn, meaning one question and one answer, and it makes no tool calls. That makes it a fit for quick questions rather than for requests that need Claude to use a tool.